Commands that Claude runs in a Claude Desktop on 3P chat can go by UTC, while a task or a Code session running on the same user's computer keeps following the computer's own clock. That split appears when Claude is not told the user's time zone. The condition that produces it is the managed-configuration key `locationMetadataEnabled` ("Location metadata") being off.